Sessions near the end of their retention period can go missing from a paged Compliance API listing without the cursor being refused. The risk arises for Claude Enterprise local sessions, which run on users' machines, when their oldest retained activity is about to age out and the `next_page` cursor in use is old: such a cursor still works but is measured against the retention boundary as it stands now. The safeguard is the 24-hour window for completing a walk of `GET /v1/compliance/apps/sessions/local`, counted from when the walk began.